"No silent supplement" is a rule in the worker-classification skill of Anthropic's employment-legal plugin. When the configured legal research tool returns few or no results for a jurisdiction-and-purpose combination, Claude is told to report what was found and stop, without filling the gap from web search or model knowledge unasked. It is to offer four options: broaden the search query, try a different research tool, search the web with results tagged `[web search — verify]`, or flag as unverified and stop. The stated reason is that a lawyer decides whether to accept lower-confidence sources.